**Q: My structured output in Ruby needs to be a list of objects, and I want between three and five of them. What's the way to say that with Anthropic's SDK?**

Define one `Anthropic::BaseModel` class for the item and another for the wrapper. In the wrapper, declare the list field with `Anthropic::ArrayOf`, placing the item class in square brackets. The size limits go on the same line as `min_length` and `max_length`:

```ruby
class FamousNumber < Anthropic::BaseModel
  required :value, Float
end

class Output < Anthropic::BaseModel
  required :numbers, Anthropic::ArrayOf[FamousNumber], min_length: 3, max_length: 5
end
```

That declares `numbers` as a required array of nested `FamousNumber` models with a minimum length of 3 and a maximum of 5. Send the wrapper class in the request as `output_config: {format: Output}`.